Three key-related conditions make Anthropic reject a Workload Identity Federation exchange with `401 authentication_error`: the issuer's JSON Web Key Set (JWKS) could not be fetched, it is out of date, or it lacks the key that signed the JWT. What to do next depends on how the issuer supplies its keys. Confirm that the JWKS endpoint answers on port 443 for issuers in `discovery` or `explicit_url` mode, and update the issuer with the rotated keys for those in `inline` mode.